Deng, a developer at an electronics reseller, has exposed his functions to a chatbot under labels such as "lookup" with a one-word explanation each, and he wonders how the model is meant to tell them apart.

The Claude Cookbook customer service agent recipe (Python SDK, published April 3, 2024, code using `claude-opus-5-5`) concludes that clear tool descriptions and schemas are what enable Claude to understand and use the available tools effectively. In the Claude API, each tool has a `name`, a `description` and an `input_schema` that lists its parameters. The recipe's descriptions say what the tool does and what it returns:

```python
{
    "name": "get_order_details",
    "description": "Retrieves the details of a specific order based on the order ID. Returns the order ID, product name, quantity, price, and order status.",
    "input_schema": {
        "type": "object",
        "properties": {
            "order_id": {
                "type": "string",
                "description": "The unique identifier for the order.",
            }
        },
        "required": ["order_id"],
    },
}
```

Deng can rewrite his tools on this pattern, describing every parameter and marking the required ones.